**Different audiences call for different files**

In most Linked billing setups (beta, Claude API), the JWT sent to `auth.claude.com` and the JWT used for federation by SDK and CLI code can't share an audience, so each is stored in its own file. The federation JWT, which belongs to the operator service account's settings, is located through `ANTHROPIC_IDENTITY_TOKEN_FILE`. The token for `auth.claude.com` comes from the developer's identity provider, targets the OAuth app's **Expected audience**, and sits in the file that `CLIENT_ASSERTION_FILE` names. That token is the client assertion.